**Respond** is the button that finishes a review of an html-plan page, the HTML plan made by the html-plan community plugin. Before pressing it, the user can pick options, edit a schema, or comment on any claim or line in the plan. Pressing **Respond** yields one answer, and the user pastes that single answer back to Claude.